**`access_type` set to `passthrough` on an EFS user profile**

`access_type` is a field a platform can set when it creates an end customer's user profile, the per-customer record whose ID accompanies that customer's requests. For Enterprise Frontier Safeguards (EFS, in beta) on Claude Models on Google Cloud (Google managed), the platform sets it to `passthrough` if the end customer buys API access from the platform. The field name varies by SDK language:

| Language | Field name |
| --- | --- |
| Default spelling | `access_type` |
| Java, PHP | `accessType` |
| C#, Go | `AccessType` |